Learners who want to get better at prompting, at evaluating what an AI produces, and at recognizing whether AI is or isn't the right tool for a job can find those topics in "AI Fluency: Framework & Foundations". It appears among the follow-up learning paths named at the end of "Introduction to Claude Cowork" on Claude Academy, where it is described as the foundations of effective work with AI.